**Can the Datadog connector for Claude be used for ongoing work, beyond one question at a time?**

Yes, according to its Claude marketplace listing. Besides answering questions about production applications, the Datadog connector can be used to run agentic loops. The wording is: "Run agentic loops to ensure you continue to maintain good observability and service management posture." The stated aim of those loops is upkeep, helping a team keep its observability and service management in good shape over time. This sits alongside the connector's other described uses, which are analyzing, investigating and acting on Datadog telemetry from Claude in natural language.